Parents have complained to Kwame, who runs a tutoring center, that his GoHighLevel text bot sends follow-ups late at night and on Sundays. It also chimes in right after one of his staff has replied. He wants it to keep sensible times.

All of this is a matter of timing, which is the job of `set-agent-hours`, a skill in MakeBox's AI Agents for GoHighLevel plugin for Claude. It sets when a GoHighLevel AI agent may answer or follow up. It covers working hours, days off, the message sent outside hours, pauses after a person writes, and the time zone.

Kwame's complaints line up with those settings. Working hours address the late texts, a day off addresses Sunday, and a pause after a person writes addresses the interruptions. He can also set the center's time zone and the message parents get outside hours.